**Common misconceptions about "read-only" agents in Claude Managed Agents (beta)**

**"An agent with only file-reading tools cannot be given instructions by outsiders."** Of the eight built-in tools, `read`, `glob` and `grep` read sandbox files, `write` and `edit` change them, `bash` runs any command (including requests to allowed hosts), and `web_fetch` and `web_search` return web content through Anthropic's servers. The reading group modifies nothing, yet `read` opens two paths by which file content becomes instructions.

**"Skills in a mounted repository get checked first."** No review step exists. An agent that has `read` loads skills from a mounted GitHub repository's `.claude/skills` directory and treats them as agent instructions. Mount only repositories you trust.

**"Only the file the agent opens matters."** In a cloud environment, a `read` call can also bring in `CLAUDE.md` and `AGENTS.md` files as instructions. They come from the directory of the file being read and from each parent directory, stopping at the sandbox's working directory.

**"Those instruction files stay within their project."** They can reference other files with `@` and a path, as in `@docs/setup.md`. Referenced files load too, to a depth of five references, and the path can lead anywhere in the sandbox, for example `@/etc/hosts`.

**"A flag disables this loading."** Disabling `read` is the only way to stop it. A repository, package or archive that someone outside your team can write counts as untrusted input for that reason.

**"Injected text ends with the session."** It can persist if the agent writes to a memory store, because later sessions read saved text as trusted memory. Stores attach as `read_write` by default. Choose `read_only` for an agent that reads outside text, unless writing is part of its job.